**Self-Test: `anthropic` Python SDK 0.x to 1.x**

Answer each question about the Python SDK for the Claude API before reading its solution.

**1. A teammate budgets a week to "learn the new 1.x way of calling the API." Is that needed?**

No. Version 1.x left every method's structure as it was and asks for no new pattern. It was kept close to the last 0.x release on purpose, and almost every edit that it requires is mechanical.

**2. The name `httpx2` shows up after the upgrade. How does it relate to `httpx`?**

It is a maintained fork of `httpx`. The 0.x releases did their HTTP work with `httpx`, and 1.x does it with `httpx2`.

**3. You run `mypy` while 0.x is still installed and see no errors. What have you learned about the upgrade?**

Very little. A type checker flags nearly all of the required edits once 1.x is installed, so install it first and run the checker again.

**4. With 1.x installed, can `pyright` output replace your own inventory of call sites?**

It should confirm that inventory, not stand in for it. An inventory is the list of places in your code that need changing. Because `pyright` and `mypy` catch nearly all of the edits and not all of them, compare their output with the list.

**5. A project's manifest and environment both show 1.x. Is there anything to do?**

There is no dependency to bump. The remaining part of the 0.x to 1.x upgrade is a cleanup of call sites.